**Q: How does an MCP server say "this will take a while, I'll process it asynchronously" instead of answering right away?**

It returns a `CreateTaskResult` in place of the request's standard result shape. SEP-2663, the Tasks Extension proposal for the Model Context Protocol (created 2026-04-27, Final), defines the type in TypeScript as a result combined with the task's metadata:

```typescript
// resultType: "task"
type CreateTaskResult = Result & Task;
```

The server MUST set `resultType` to `"task"` so the client can tell this apart from a standard result such as `CallToolResult`. The proposal supports this for `tools/call`, and the server MUST NOT send `CreateTaskResult` to a client that did not include the `io.modelcontextprotocol/tasks` extension capability on that request. Changes after finalization are found in the current MCP specification.